A print shop runs its prepress agent's sandbox on a machine in the back office. The developer plans to give each job three things at startup: an uploaded PDF, a code repository of templates, and notes remembered from earlier jobs.

Only the third fits the session's resource list. Claude Managed Agents sessions on `self_hosted` environments attach memory stores (public beta), persistent collections of text documents, the same way as other sessions: through `resources[]` at session creation. `memory_store` is the only resource type these environments accept, so `file` and `github_repository` entries can't be used there. In Python:

```python
session = client.beta.sessions.create(
    agent=agent.id,
    environment_id=environment.id,
    resources=[{"type": "memory_store", "memory_store_id": store.id}],
)
```

Platform matters too. Memory stores are not available on self-hosted environments on Claude Platform on AWS or Claude Models on Google Cloud (Anthropic managed).